**Capping the memory that Claude Code tool commands can use**

On Linux and WSL, Claude Code v2.1.233 or later can hold Bash and PowerShell tool commands to a memory ceiling, with Monitor tool commands included on v2.1.246 or later. A ceiling looks like `4G`: plain digits, either alone as a byte count or followed by `K`, `M`, `G`, or `T`. Use `off` or `0` for no ceiling. The size goes in `CLAUDE_CODE_TOOL_MEMORY_LIMIT`:

```json
{
  "env": {
    "CLAUDE_CODE_TOOL_MEMORY_LIMIT": "4G"
  }
}
```

Editing the value mid-session requires relaunching `claude` once the first process Claude Code started has already switched the cap on or off.